Naveen built a permissions table keyed on email address for his team's staging database proxy. A developer dispatches a Claude Code session from the command line, and the proxy can't find any address to look up, even though a real person created the session.

Email isn't guaranteed. In session tokens from a Claude Code self-hosted environment, which is in public beta on Team and Enterprise plans, the claims `act.email` and `account_email` are optional even for user-created sessions. Anthropic records them at session creation only when the creating request's credentials carry an email, and a session dispatched from the CLI can lack both.

Naveen should re-key the table on `act.sub`, which has the form `user:<id>` for a user, or on `ccr:account_id`, the creating user's Anthropic account ID. He can still read `act.email` when it's present, without requiring it.